Priyanka has just joined the operations team at a logistics firm and has been asked to script how the company's projects get labeled. She needs to know where the relevant calls are documented before writing anything.

The place to look is the Apps page of the Claude API's beta organization reference, at platform.claude.com/docs/en/api/beta/organization/apps. Every endpoint there sits under `/v1/organizations/apps`, and together they cover three things: project tag keys, the values on each key's list, and the tags on an individual project.

```
GET  /v1/organizations/apps/project_tag_keys
GET  /v1/organizations/apps/project_tag_keys/{project_tag_key_id}
GET  /v1/organizations/apps/project_tag_keys/{project_tag_key_id}/values
POST /v1/organizations/apps/project_tag_keys/{project_tag_key_id}/values
GET  /v1/organizations/apps/projects/{claude_project_id}/tags
POST /v1/organizations/apps/projects/{claude_project_id}/tags
```

The first two read tag keys, the middle two list and add a key's values, and the last two read and update one project's tags.